A contractor is adding Claude-written weather briefings to a farming app hosted on Amazon EKS. She plans to have each pod sign in using a token that Kubernetes mounts on disk, and she is drafting an access request for the client's infrastructure team.

This is the EKS projected-token path of Workload Identity Federation for the Claude API. It has two requirements of its own:

- an EKS cluster with an IAM OIDC provider enabled
- `kubectl` access to that cluster

Both come on top of the general prerequisites for federating from AWS. Those are a workload with an attached IAM role, the `aws` CLI or an AWS SDK in the workload, familiarity with service accounts, federation issuers and federation rules, and permission to create those three resources in the Claude Console for the Anthropic organization.